**Where `paths` patterns start**

`paths` on a Claude Approvals rule lists the changed files that the rule matches, and each pattern is written as a path from the directory that holds the `.claude` folder. Because of that starting point, `*.md` matches only the Markdown files beside the policy file's `.claude` folder. Matching at any depth takes `**/*.md`. A file that a pull request moves counts twice for matching: at its old path and at its new one.

```yaml
# in .claude/approvals.yml
    paths: ["**/*.md"]
```